**How to build a context layer for Claude Code on a legacy codebase, following the MacCoss Lab**

These steps follow the practice of Brendan MacLean, who maintains the open source protein analysis software Skyline at the University of Washington's MacCoss Lab. "Context" here means the recorded files and documentation that tell Claude about a project.

1. **Record what should last.** MacLean's advice starts from the point that the to-do lists and plans Claude generates don't persist across sessions. Context persists, and it has to be maintained deliberately. In his advice, this is the step most developers skip and the reason most developer success plateaus.

2. **Choose a home for it.** MacLean moved all AI context into its own repository, pwiz-ai. His reasons were that context and code grow at different speeds, that context applies across every branch and time point, and that keeping it inside the code repository was becoming limiting. Using the same repository as the code is a valid alternative if the context is versioned, maintained and available when needed.

3. **Use the root file for orientation.** The CLAUDE.md file at the root of pwiz-ai handles environment setup and points to documentation. It gives the "lay of the land," and the expertise goes elsewhere.

4. **Put expertise in skills.** Skills are an open format for giving agents capabilities and expertise. MacLean's debugging skill is designed to move Claude out of "guess and test" mode and toward root cause analysis before any fix is attempted.

5. **Give critical skills explicit conditions.** A skill can be triggered manually or automatically, and MacLean tunes his most critical ones. The description of his debugging skill reads:

```
ALWAYS load when investigating bugs, failures, or unexpected behavior.
```

6. **Keep tending it.** MacLean says to "treat it like any other project artifact: version it, grow it, maintain it."